Handing over a home-brewing advice app to a new maintainer, a developer writes an inventory command. It prints every bulk job, uploaded file, skill and available model, then shows details for the one model the app uses. She wants the lowest access level that runs it.

In Claude Models on Google Cloud (Anthropic managed), each collection route has its own `list` permission, and fetching one model uses a `get` permission:

```
GET /v1/messages/batches     messageBatches.list
GET /v1/files                files.list
GET /v1/skills               skills.list
GET /v1/models               models.list
GET /v1/models/{model_id}    models.get
```

The last line is separate from `models.list`: listing models and retrieving one model are authorized by different permissions. All five are held by the Admin, User and Viewer roles alike. The inventory command only reads, so `roles/claude.viewer`, granted on the Google Cloud project, runs every step of it.